Files API support is identical on the Claude API, Claude Platform on AWS, and Claude Models on Google Cloud (Anthropic managed). The Files API keeps an uploaded file under a `file_id` for repeated use, and on each of these three platforms two APIs can work with such files. The Messages API has the status Available on all models, and Managed Agents has the status Available on all models as well.